`GITHUB_REPO` in the Makefile of Anthropic's archived riv2025-long-horizon-coding-agent-demo has a default that points at the original deployment's repository, shown here with placeholders:

```makefile
GITHUB_REPO ?= <ORIGINAL_OWNER>/<ORIGINAL_REPO>
```

The `make reset` target reads this variable to close issues and delete branches. On a different deployment, running it without an override would act on the wrong repository. LEARNINGS.md recommends either removing the default entirely, which forces an explicit override, or detecting the repository automatically:

```bash
gh repo view --json nameWithOwner -q .nameWithOwner
```